**Refused collector addresses in Claude for M365**

A refused collector address is a custom OpenTelemetry collector address that the Claude for M365 add-in has loaded but does not accept. From the moment it has loaded such an address, the add-in sends no traces or logs. They do not go to that collector, and they do not fall back to Anthropic either. Metrics are not affected.